Keeping summaries accurate is the reason Oneteam gives for building a reporting guide into its Claude connector. When a report on Oneteam Employee Experience Platform data takes several steps, the guide, in Oneteam's account, leads Claude through that flow. In the Oneteam connector's list of tools, the guide appears under the name `get_reporting_guide`.